A consultant adapting an AI assistant for a plumbing firm has read the general warning about mistaking missing data for good news. Now he needs the specific pitfalls of the firm's accounting software and its email account.

The "Absent is not zero" file in Anthropic's Small Business plugin for Claude (`small-business/shared/absent-is-not-zero.md` in the knowledge-work-plugins repository) keeps the general rules, and says the detail "lives with the connector it belongs to." A connector is the link between the plugin and an outside tool. The file points to two connector-specific files:

- `quickbooks-report-traps.md` covers summary objects contradicting their own rows.
- `gmail-inbox-traps.md` covers label queries, machine noise and credentials.

For the accounting reports he would open the QuickBooks file, and for inbox searches the Gmail file.